Priyanka runs a two-person software shop and has built a small add-on that lets Claude look up her customers' shipping records. Several clients have asked where they can find it, and she wants it listed in a place where Claude users browse for such tools. She needs to know whether there is a way to send it in herself.

There is. Anthropic launched a new submission portal through which developers can submit plugins to the Claude directory. The condition is the plan: the portal is for developers on paid Claude plans. Priyanka pays for her Claude plan, so she qualifies and can submit her plugin through the portal. A hobbyist friend of hers who is not on a paid Claude plan falls outside the group of developers that Anthropic's changelog names for the portal.